**Automatic saving before Claude reads or changes files in VS Code**

Ahead of each run of the Read, Edit or Write tool, the Claude Code extension for VS Code auto-saves files. Nobody has to enable this, since it is active on a default configuration. A developer who notices files being saved just as Claude starts reading or editing, and who wants to control that, should look for the setting named `claudeCode.autosave`, whose default is `true`.